**What stops one tenant from posting to another tenant's agent session?**

I'm looking at the Kubernetes setup in the Claude Cookbook recipe "Hosting your agent". `server.py` doesn't seem to know who owns which session, so where is that enforced?

**Answer:** Enforcement happens in the gateway that the Kubernetes tier places in front of the Claude Agent SDK agent. It authenticates each caller and forwards only the `session_id`s that caller owns, supplying the auth that `server.py` leaves out.

Every session is scoped to the tenant that created it. With the recipe's two demo tenants, alice and bob, a `POST /sessions/{id}/messages` to one of alice's sessions works when it carries `Authorization: Bearer <alice-token>`. Send the identical request with bob's bearer token and the gateway responds with a 403.